**My parser reads `domain` from every domain event in the Claude Compliance API, but it never finds one on the "add initiated" records. Is the data broken?**

The data is fine; your parser is expecting a field that this activity type does not define. In the feed returned by `GET /v1/compliance/activities`, `org_domain_add_initiated` (object `OrgDomainAddInitiated`) records that verification of an organization domain was initiated, and its schema contains no `domain` field. It carries only `type`, `actor`, `id`, `created_at`, `organization_id` and `organization_uuid`.

The two related activities, `org_domain_verified` and `org_domain_removed`, do define `domain`, as an optional string that can be null. Read the domain name from those records, and handle it being missing or null there too.